An overkill construction, in the presentation guide of Anthropic's math-olympiad skill, is one of seven anti-patterns to fix when a verified proof is rewritten for readers. The guide gives a tell for spotting it: the bound being proved is parametrically stronger than what the next line of the proof consumes. Once the presentation agent, the fresh agent doing the rewrite, sees this mismatch, its instruction is short: "Weaken it until it's tight."